**I trimmed the list of tools Claude may use in our GitLab job down to Bash, Read, Edit and Write. Now it doesn't comment or create MRs anymore. Did I break something?**

Most likely you removed the GitLab tool. When a Claude Code job in GitLab CI/CD (a beta integration) can't write comments or open merge requests, one thing to check is that the `mcp__gitlab` tool is enabled in the `--allowedTools` flag. Put it back alongside the other four:

```bash
claude -p "Review this MR" --permission-mode acceptEdits --allowedTools "Bash Read Edit Write mcp__gitlab"
```

Should the failure continue with the tool allowed, check that `CI_JOB_TOKEN` has sufficient project permissions, or switch to a Project Access Token with `api` scope.